In the **Connect storage** dialog of the Claude Console, **AWS account ID** arrives already filled in. Its default is the ID of the AWS account where you signed up for Claude Platform on AWS. Leave it as is when the bucket for Enterprise Frontier Safeguards (EFS, beta) will be created in that account. Change the ID when the bucket should be created in a different AWS account.